**I'm in the Claude Console trying to turn on 30-day retention, but I can't find an option called "Standard data retention." What am I missing?**

In some organizations, such as those approved for Enterprise Frontier Safeguards, that option is named **Anthropic managed**. For an organization with legacy zero data retention (Legacy ZDR), the steps are:

1. Open the Data retention page at `platform.claude.com/data-controls/retention` and choose the workspace from the dropdown menu at the top.
2. Select **Standard data retention** (or **Anthropic managed**) and click **Save**.
3. Review and accept the terms in the confirmation dialog. Retention turns on only after you accept.
4. Reload the page and confirm the selection.

Requests from that workspace to Covered Models, such as Claude Opus 5.6, then succeed. If your Business Associate Agreement covers protected health information only under ZDR, keep it out of this workspace.